**What's at the top of page 1 in an `earnings-preview-single` report?**

Page 1 of the report from S&P Global's `earnings-preview-single` skill is the cover and thesis. It opens with the yellow, centered AI disclaimer banner, which reads "Analysis is AI-generated — please confirm all outputs". Next comes a header giving the company name with its ticker, the industry and the report date. The title follows, and it has to be thematic and specific to the quarter being previewed. The skill's own example is "Walmart Inc. (WMT) Q4 FY2026 Earnings Preview: Holiday Harvest — Can Furner's First Print Confirm the $1T Thesis?"